# Claude Sonnet 5.6: a model profile

Claude Sonnet 5.6 is the Claude model that Anthropic describes as the best combination of speed and intelligence. On the Claude API it is addressed as `claude-sonnet-5-6`. The model came out on December 21, 2026, carries the status Active (latest), and has a retirement date no earlier than December 21, 2027, one year after release.

Its intended territory is well-scoped work in three areas: coding, agents, and enterprise workloads. Representative jobs are fixing bugs, generating targeted pieces of code, analyzing data, creating content, understanding visual material, and using tools as an agent.

The context window of Claude Sonnet 5.6 is 1M tokens. A response on the synchronous Messages API can run to 128K tokens. Inputs may be text, images, or both, while the output is text. Two dates describe what the model knows. The reliable knowledge cutoff marks the date through which its knowledge is most extensive and reliable, and the training data cutoff is listed separately. For Claude Sonnet 5.6 both fall in October 2026.

Thinking on Claude Sonnet 5.6 is adaptive, meaning that the model decides for itself how much to think, and this mode is always on. A developer influences the depth through the effort parameter, whose value on the Claude API is `medium` unless another is set. Adaptive thinking should be kept distinct from extended thinking, which is the manual `budget_tokens` mode found on earlier Claude models.